**Valid for the first model, rejected by the second**

A Claude request can be accepted by its original model, be refused, and then hit a 400 on the retry because the fallback model doesn't support its `speed` or effort level. The fix belongs on the fallback entry, although streamed retries in Java, Ruby, TypeScript and C# use only the entry's `model` and `speed`. A request with `thinking: {"type": "between_tools"}` is the lone case that's rewritten, becoming `disabled` unless the entry's own `thinking` applies. Everything else is left unadjusted by the beta client-side refusal fallback middleware.